`terraform destroy` will still refuse to remove a trial of the Claude Gateway Cloud Run example (anthropics/claude-code) if the user only edits the config, because the provider reads the protection value from state. The fix is to run `terraform apply` after the edit, which writes the change to state, and to destroy only after that. The value in question is `deletion_protection`, which guards Cloud SQL and Cloud Run against accidental deletion, defaults to `true`, and must become `false` for teardown.